**Your spend**, a column on the Claude Console's User profiles page, is your own cost for a profile's requests before Anthropic applies any credits. Requests that a customer pays for leave it unchanged. So after you move a customer from their API key to Linked billing (Claude Platform OAuth, beta) and set `bill_to: "user_profile"` in `billing_policy`, their requests add nothing to **Your spend**. They do add to the **Requests** figure for that customer's profile.